Kwame leads a small team that builds invoicing software. On Monday three changes got no automated review: a dependency bump from Dependabot, a contribution from an outside developer's fork, and a branch named `review-crew/pr-41` aimed at a colleague's branch. He suspects something is broken.

All three skips are intended. In the pull request review crew from anthropics/claude-quickstarts, the crew job in `review.yml` runs on each ready pull request from a branch of the same repository. It skips Dependabot's pull requests, pull requests from forks, and the crew's own stacked pull requests, which go from branches named `review-crew/pr-N` into another branch.

When the job does run, it holds the model key and a read-only token, and it runs the pull request's code only inside the sandbox.